State drift is the problem that one recommendation for Flutter apps built on the Zoom Video SDK is meant to prevent. The recommended measure is to refresh the participant list through a single code path. It appears in the remote media rendering pattern of the Event Handling Pattern example, in the partner-built Zoom plugin within Anthropic's knowledge-work-plugins GitHub repository.